Mid-conversation system messages, effort, tool use and the bash tool are the documented Claude features underneath the Python orchestration mode example; the mode itself is not an API parameter. System messages placed mid-conversation carry the mode reminders, on the models and platforms that support them. Effort is set to a level the API accepts, `xhigh` here, at the top level of each request with no beta header. Tool use covers defining tools and handling calls and results. The Anthropic-defined bash tool runs locally, without a sandbox.